Priya manages a scheduling app for dental clinics. Over a month she has interviewed receptionists, run a survey on why bookings get cancelled and collected written feedback, and she wants one organized account of what it all says.

The synthesize-research skill was written for this job. It belongs to the product-management plugin in Anthropic's GitHub repository anthropics/knowledge-work-plugins, and it turns user research from interviews, surveys and feedback into structured insights and recommendations. The plugin is designed primarily for Cowork, Anthropic's agentic desktop application, and also works in Claude Code. It installs with two commands:

```
claude plugin marketplace add anthropics/knowledge-work-plugins
claude plugin install product-management@knowledge-work-plugins
```

Priya invokes the skill as `/synthesize-research`, with a research topic or question as its argument:

```
/synthesize-research why patients cancel bookings
```